**Fast Decision Tree: the UI does not open**

The Fast Decision Tree in the Contact Center Web 5-Minute Preflight Runbook, from the partner-built Zoom plugin in Anthropic's knowledge-work-plugins repository, maps Zoom Contact Center failures to causes. Its first branch reads: "UI does not open -> invalid `entryId`/`apiKey` or missing init/listener sequence." The runbook defines `entryId` as the credential for chat, video and ZVA entry points and `apiKey` as the one for scheduled callback and campaign/tag use cases.